**`disableAutoUpdates` from a bootstrap server**

`disableAutoUpdates` set to `true` by a bootstrap server (an organization's HTTPS endpoint for per-user configuration) is kept between launches on Claude Desktop 7.37095.0 or later.

```json
{ "disableAutoUpdates": true }
```

Updates then stay blocked at each launch with no time limit. The block lifts when the app gets a usable response at a launch and that response omits the key or sets it to `false`; it ends at that launch or the next one. A `401`, a `5xx`, or a response to a request with nobody signed in leaves the block in place. Signing out ends it.